`GOPRIVATE` is the Go setting used to bring a module from another host, one outside the well-known public module hosts, into a Claude Managed Agents (beta) sandbox with `limited` networking. First add the module's host, such as `go.example.com`, to the environment's `allowed_hosts`, along with any other host that stores the code. Then, in each session, have the agent run this before fetching the module:

```bash
go env -w GOPRIVATE=go.example.com
```

Several hosts are separated with commas. The setting stops verification against `sum.golang.org`, so it is only for trusted hosts.